`apt install claude-desktop` installs the Claude desktop app on Linux (beta) and, by default, also pulls in the QEMU and UEFI firmware packages that Cowork needs, because they are marked as recommended packages. Cowork is the app's part for longer agentic work. Those packages are skipped when the install used `--no-install-recommends` or when the system is a minimal image that leaves out recommended packages. Cowork then reports "Cowork requires QEMU" and displays the `apt install` command to run.